Four fields in the example response of Get Invite, a beta organization endpoint of the Claude API, are `role`, `status`, `email` and `rbac_group_ids`. The example invite has `role` `"admin"` and `status` `"pending"`, an email address in `email`, and an array of strings in `rbac_group_ids`. An excerpt with those example values:

```json
{
  "email": "user@example.com",
  "rbac_group_ids": [
    "string"
  ],
  "role": "admin",
  "status": "pending"
}
```